Every September, Grace's tutoring company hires a batch of developers, and she asks them one at a time to join the company's Anthropic organization. This year she wants the onboarding script, written in TypeScript, to do the asking and to print a listing of who has been asked.

Organization invites fit this job. In the Anthropic TypeScript SDK they are a beta resource at `client.beta.organization.invites`. Calling `create` sends POST /v1/organizations/invites and returns a `BetaOrganizationInvite`. Calling `list` sends GET /v1/organizations/invites and returns a `BetaOrganizationInvitesPage`. Each method takes a params object as its only argument.

```ts
const invite = await client.beta.organization.invites.create({ ...params });
const page = await client.beta.organization.invites.list({ ...listParams });
```

Her script calls `create` once per new hire, with that request's parameters in `params`, and calls `list` at the end. `client` is the SDK client.